On-demand compaction works with six Opus models, four Sonnet models and one Haiku model, in addition to Fable and Mythos models. The feature is a Claude API beta (header `compact-2026-09-04`) that summarizes a conversation when the application requests it.

- Opus: `claude-opus-4-6`, `claude-opus-4-7`, `claude-opus-4-8`, `claude-opus-5`, `claude-opus-5-5`, `claude-opus-5-6`
- Sonnet: `claude-sonnet-4-6`, `claude-sonnet-5`, `claude-sonnet-5-5`, `claude-sonnet-5-6`
- Haiku: `claude-haiku-5-5`